**Inconsistent env variable names across Zoom Rivet samples**

Environment variables are not named the same way from one Zoom Rivet sample repository to the next. Among the conventions that appear are `StS_*`, `WEBHOOK_SECRET_TOKEN` and keys defined per module. The Rivet SDK skill in the partner-built Zoom plugin for Claude flags this as drift between the repos and settles on standardized names, which it keeps in `environment-variables.md`.